Wedding galleries on a photographer's PHP site need short welcome blurbs. Her web developer has a working Python snippet that says `max_tokens=1000` and is translating it line by line.

In the Anthropic PHP SDK, the Messages API call takes named arguments, and the token limit is spelled in camelCase: `maxTokens`. The client is `Anthropic\Client`, created with `new Client()`. The model constant comes from `Anthropic\Messages\Model`, and each message is an array with `role` and `content` keys.

```php
<?php
require 'vendor/autoload.php';

use Anthropic\Client;
use Anthropic\Messages\Model;

$client = new Client();

$message = $client->messages->create(
    model: Model::CLAUDE_OPUS_5_6,
    maxTokens: 1000,
    messages: [
        [
            'role' => 'user',
            'content' => 'Write a two-line welcome for a lakeside wedding gallery.',
        ],
    ],
);
```

`Model::CLAUDE_OPUS_5_6` selects `claude-opus-5-6`, the model the Python version named as a string. The constructor is called with no arguments, and the SDK reads `ANTHROPIC_API_KEY` by itself.